Every time Darnell rewords the instructions for his support-ticket summarizer, he pastes in the same three tickets and judges the results by eye. He cannot tell whether Tuesday's version is really better than Monday's.

What he needs is an eval, short for evaluation, and Claude Academy teaches the topic in the "Prompt evaluation" module of its course "Building with the Claude API". After an opening lesson also called Prompt evaluation, the module covers A typical eval workflow, Generating test datasets, Running the eval, Model based grading and Code based grading. Generating test datasets addresses his shortage of examples, and the two grading lessons address his habit of scoring by eye. A "Quiz on prompt evaluation" closes the module. Darnell finds it at academy.claude.com, directly after the module "Accessing Claude with the API".